While wiring Claude to an accounting workstation, Ingrid planned to send a fresh screen image and a status dictionary back from every click and keystroke. She wants to know what each action is actually supposed to hand back.

In a driver for the beta computer toolset in the Anthropic Python SDK (a `BetaAbstractComputerToolset20260801` subclass), the return type depends on the tool. `screenshot` and `zoom` return a `BetaScreenshotResult`. `cursor_position` returns a `BetaComputerCursorPositionResult`. Every other tool, including `left_click`, `type` and `scroll`, returns nothing or one line of text for the model. Images therefore belong to `screenshot` and `zoom`, and her click method can simply end after calling her backend, the object that reaches the desktop.

```py
def screenshot(self, context: BetaToolsetCallContext, input: BetaComputerScreenshotInput) -> BetaScreenshotResult:
    return BetaScreenshotResult(data=self.backend.png_base64())

def left_click(self, context: BetaToolsetCallContext, input: BetaComputerLeftClickInput) -> None:
    self.backend.click(input.coordinate, input.text)
```